CREparser Deal Review, a Claude marketplace connector for commercial real estate documents, lists four core review tasks. It can tie each rent roll unit out against its lease. It can check the totals and NOI (net operating income) of a T12 operating statement month by month. It can test an offering memorandum's claims against the property's own documents. Finally, it can abstract a loan's terms, reserves and deadlines.